One benefit of the Claude API memory tool, usable with Claude 4 and later models, is just-in-time context retrieval: information is fetched when it is needed rather than loaded at the outset. An agent records its findings in memory files and reads a file back on demand. The active context therefore stays centered on the task at hand. This matters most in long-running sessions, which would otherwise overwhelm the context window.